**Pop Ups & Forms - Poptin: an overview of the marketplace plugin**

Pop Ups & Forms - Poptin is a plugin in the Claude marketplace, made by Poptin. It brings two kinds of work on Poptin popups and forms into Claude. The first is analysis of how popups and forms perform. The second is a set of changes to popups and forms that already exist in Poptin: renaming them, pausing them, resuming them, moving them to another domain, or deleting them.

The marketplace files the plugin under two categories, Marketing and Websites. Its developer tier is Verified, a label given to plugins that come from developers whose identity Anthropic has verified. The label therefore describes the developer, which in this case is Poptin.

Three components make up the plugin. One is a connector, the part that links to an outside service; it is named Poptin Popups and Forms and connects to `mcp.popt.in`. The other two are skills, each covering one kind of task:

- `analyze-poptin-popups-and-forms`
- `manage-poptin-popups`

The skill names follow the two halves of the plugin's purpose. The word "analyze" in the first matches the performance analysis, and the word "manage" in the second matches the rename, pause, resume, move and delete actions on existing items.